Nadia runs a small catering business, and more than one Claude account is tied to her email address. She wants to get rid of one she no longer uses and keep the one holding her menu planning. She had intended to give just her email address and ask for "my account" to be deleted.

That is not specific enough. When multiple Claude accounts are associated with the same email address, the user needs to specify which accounts to delete when making the deletion request. Nadia should state clearly which account goes, since her email address points to more than one.

Care is worthwhile here because deleting a consumer Claude account (Free, Pro or Max) is permanent and ends access to its saved chats. If the account she is removing has a Pro or Max subscription, it must be cancelled and lapse first.